A microbiologist knows her project's weak points and now needs a schedule and fallback plans. Page 2 of the Risk Assessment Document from the risk assessment skill in Anthropic's Bio-Research plugin, the Risk Mitigation Plan, supplies the layout.

It covers the top 3 high-risk assumptions. Each is stated clearly, with its current risk level and timeline, why the risk exists, a mitigation strategy and a go/no-go experiment, a test that decides whether work continues. The revised timeline template puts the early tests first:

```
Month 0-6:   [Early go/no-go experiments]
Month 6-12:  [Based on go/no-go results]
Month 12-18: [...]
Month 18+:   [...]
```

Contingency plans follow: Plan B if assumption X fails, Plan C if assumption Y fails, and the multiple paths by which the project can succeed.